**How to retire stale flags with the GrowthBook Skills plugin**

Several commands of the GrowthBook Skills plugin, which is listed in the Claude plugin marketplace, bear on removing feature flags that have gone stale. One sensible order for them is shown here.

1. **Configure credentials.** Use of the plugin starts with setup, which configures your GrowthBook API credentials. After that, the other commands can be run.

```
/growthbook:gb-setup
```

2. **Find candidates.** The discovery skills let you search, filter and audit your inventory of flags. They apply staleness criteria to surface the flags that are candidates for cleanup.

```
/growthbook:flag-search
```

3. **Check what the flag touches.** Before changing anything, use the dependency graph skill. It traces the flag's prerequisites, its reverse dependencies (what depends on this flag) and its linked experiments. The purpose is to assess blast radius, meaning how far the effects of a change would reach. This command visualizes the dependencies:

```
/growthbook:flag-graph
```

4. **Remove the flag.** The plugin's listing states that it can safely archive or delete stale flags with automated code-reference inlining, so both archiving and deletion are available.

```
/growthbook:flag-cleanup
```

Only the first step has a fixed position in the plugin's own instructions, which say to start with `/growthbook:gb-setup`. Placing the graph ahead of the cleanup follows from the graph skill's stated role of assessing impact before changes are made.